# Questions and Answers: Standing Instructions in Claude

**Does Claude have any instructions before I write my own?**
Yes. Claude comes with built-in standing instructions known as its system prompt. Standing instructions are guidance that persists without being retyped.

**Who writes the system prompt, and when does it apply?**
Anthropic writes it. It is part of Claude's context, which means it is in every chat and is sent with every message you send.

**How do global instructions differ from the system prompt?**
The author is different. You write global instructions, and they are likewise included in Claude's context in every chat.

**What if I want something more flexible than global instructions?**
There are three alternatives: a folder with files that Claude can reference, a skill, and Claude's memory.

**What exactly is a skill?**
A skill holds standing instructions for one kind of job. You trigger it when it would be helpful, and Claude loads its instructions at that moment. This separates it from global instructions, which are present no matter what the chat is about.

**What can Claude's context window contain altogether?**
The context window can include the system prompt, your global instructions, memory notes (which Claude writes if memory is turned on), files from a folder, a skill's instructions, and the message you write.

**Where does my own message sit among all of this?**
Your message comes after the standing instructions.